# A Conversation Between Two Engineers About Trying Claude Managed Agents

**Priya:** I want to prototype on Claude Managed Agents, Anthropic's harness for long-running agent tasks. It's in beta, so how long is the wait for approval?

**Tomas:** There isn't one for cloud or self-hosted sandboxes, because you don't apply to join. You do have three conditions to meet. You need credentials, either for the Claude API or for a cloud platform that offers Managed Agents. Each request to a Managed Agents endpoint needs a beta header. And for those sandboxes, the organization can't have HIPAA readiness enabled.

**Priya:** Which cloud platforms count?

**Tomas:** Amazon Bedrock, Claude Platform on AWS, and Claude Models on Google Cloud (Anthropic managed). With the Claude API itself, that makes four. Some features and session behavior on those three differ from the Claude API.

**Priya:** Is it past beta on any of them, or for any model?

**Tomas:** No. The status is beta on all four platforms, on every model.

**Priya:** What does the header actually do?

**Tomas:** Beta headers are how the Claude API exposes experimental features and new model capabilities ahead of their arrival in the standard API. The Managed Agents value is `managed-agents-2026-04-01`.

**Priya:** So I add it to my client setup?

**Tomas:** Only if you write raw HTTP. The SDK fills it in, and so does the `ant` CLI. By hand, you send this:

```
anthropic-beta: managed-agents-2026-04-01
```

**Priya:** Always that exact line?

**Tomas:** It's the default. If the documentation page for the feature you're calling gives other header instructions, those win.